Marek writes Claude Code hooks for his team. One of them logs activity from MCP servers, and he has been keeping a hand-written list of server names to separate the ones that belong to Claude Desktop from the ones his colleagues added. The list keeps going stale.

A field in the hook's input can replace the list. Claude Code 2.1.337 (December 4, 2026) added `built_in` to the MCP server details that hooks receive, and Claude Desktop sets `built_in` on its own servers. Marek's hook can read that field to recognize a server that Claude Desktop supplies.

The field does not mean that a server is harmless. Some of Claude Desktop's own servers run commands or control the computer, so a hook that waves through everything marked `built_in` also waves through those servers.